**How do I get two values into a single custom header? Using `anthropic` 1.x in Python.**

Join them with a comma and send one entry. The approach that no longer works is writing the name in two casings to get two header lines, because the `anthropic` Python SDK 1.x matches header names case-insensitively and keeps only the later entry.

```python
# Only "mobile" is sent on 1.x
extra_headers={"X-Source": "web", "x-source": "mobile"}

# Both values are sent
extra_headers={"X-Source": "web,mobile"}
```

The rule is the same across `default_headers`, `extra_headers`, `with_options(default_headers=...)` and `ANTHROPIC_CUSTOM_HEADERS`. When upgrading from 0.x, change a duplicate-casing pair only where the code depended on both lines being sent.